A data warehouse loader at an insurance company copies claude.ai chat records daily. It fetches the employee list, then loops over each person and asks for their chats, which takes a lot of bookkeeping code.

The Compliance API offers a simpler route for Claude Enterprise organizations. Its List chats endpoint, `GET /v1/compliance/apps/chats`, is organization-wide by default: with `user_ids[]` left off, it includes every chat the Compliance Access Key covers. Adding `order_by=updated_at` sorts the results by last update time.

This combination is the recommended way to export chats and keep the export current. A single paginated loop picks up new chats, chats with new messages, and chats deleted in claude.ai for every user. The loader can drop its user enumeration step entirely and advance through the list by sending each response's `last_id` back as `after_id`.